**Can I just omit `injection_location` on an environment variable credential and let my self-hosted Claude Managed Agents server pick a default?**

You can't leave it out. A self-hosted server requires the field, and it accepts a single value, written in JSON as:

```json
{"header": true}
```

Omitting it or sending something else breaks one of the server's rules, and the request comes back as a `400` error naming the field. In the Java and PHP SDKs the field is called `injectionLocation`, and in C# and Go it is `InjectionLocation`.

The value matches how the egress gateway works. That proxy replaces the sandbox's placeholder with the real secret in request headers only.